**Chatting with Claude helps, but I have to sit there steering it the whole time. Is there a way to learn to get work done when I'm away?**

The "Learn to work agentically" section of Claude Academy's AI Fluency for Scientists (beta) addresses this limit. In a chat you direct every step, so the AI saves you time only while you are there. The section teaches you to hand over a whole workflow and to know whether you can trust the result. You finish with two things: a tested skill that does part of your work the way you would, and an agent that reports on your field every week.